**On my team, skills only change when a human edits them between runs. I assume that's still how it has to work with Claude Fable 5?**

It doesn't have to. Claude Fable 5 does a good job of updating skills (the reusable instructions an agent follows) as it works, drawing on what it learns from the task in front of it. This matters during a migration, because skills written for prior models are often too prescriptive for Claude Fable 5 and can lower output quality. You should still review existing prompts and skills yourself and consider removing older instructions where default performance is better, but Claude Fable 5 can also revise them in the course of a task.